# How to find each member's last active day on Claude Enterprise

An admin who wants to see when members last used Claude can read `last_activity_date` from the List User Activity endpoint of the Claude API (`GET /v1/organizations/analytics/users`).

**1. Check access.** The organization has to be on a Claude Enterprise plan, and the API key has to carry the `read:analytics` scope.

**2. Ask for a date range.** With a single `date`, `last_activity_date` simply equals that date. A range is more informative. In date-range rollup mode the field reports the latest active day from `starting_date`, which is included, up to `ending_date`, which is not.

```bash
curl -G https://api.anthropic.com/v1/organizations/analytics/users \
    -H 'anthropic-version: 2026-10-21' \
    -H "Authorization: Bearer $ANTHROPIC_API_KEY" \
    -d 'starting_date=2026-03-01' \
    -d 'ending_date=2026-04-01'
```

This request covers March 1 through March 31, 2026.

**3. Read the value as window-bound.** It is a UTC day in YYYY-MM-DD form, the most recent one inside the requested window with any counted activity. A day before `starting_date` is never returned, so activity from February does not show up here.

**4. Narrow by group if needed.** Adding `filter[]=rbac_group_id:{id}` scopes results to a role-based access control (RBAC) group. Only days that match the filter count, so the date becomes the last day the user was active while belonging to that group, in line with the other metrics on the row.

**5. Handle a missing field.** While last-activity reporting is not enabled for the organization, the response leaves `last_activity_date` out altogether. An absent key in that case says nothing about whether the member was active.